**Counting tokens: two agents, five sessions**

Picture two agents in Claude Managed Agents that use the same credential, one running three sessions and the other two. Anthropic holds two access tokens, one per agent, and each agent's sessions share theirs. Neither token is requested before a call needs it, and each is renewed by Anthropic near expiry or after the server answers 401. Workload authorization grants (credential type `wag`, in beta) divide tokens this way.